# Decision guide: `inputRequests`, `requestState`, or both

An MCP server using Multi Round-Trip Requests (MRTR), part of the 2026-07-28 specification, signals that it cannot yet finish a request by returning an `InputRequiredResult`. The result has two optional fields, and the combination the server picks determines what the client has to do.

`inputRequests` is a map of things the server wants from the client. Its keys are identifiers chosen by the server that MUST be unique within the request's scope, and the only permitted values are `ElicitRequest`, `CreateMessageRequest` and `ListRootsRequest` objects. `requestState` is an opaque string in which the server stores context for the retry.

| Server sends | Before retrying, the client | In the retry, the client |
| - | - | - |
| `inputRequests` only | MUST construct the requested inputs | MUST NOT include `requestState` |
| `requestState` only | MAY retry immediately | MUST echo the exact `requestState` |
| Both fields | MUST construct the requested inputs | MUST echo the exact `requestState` |
| Neither field | Not applicable | Not applicable |

The last row describes an invalid response. Although each field is individually optional, every `InputRequiredResult` MUST contain at least one of them.

**Choose `inputRequests` alone** when the original parameters plus the client's answers are enough to complete the operation.

**Choose both** when you need answers and also have context to carry over to the retry.

**Choose `requestState` alone** when there is nothing for the client to gather but the retry should bring context back. With no inputs to construct, the client is free to resend at once.

Whenever `requestState` comes back, treat it as attacker-controlled input, and protect its integrity if it influences authorization, resource access or business logic.